**Creating, reading, editing and listing beta vaults with Go**

Two paths cover these vault operations. The collection /v1/vaults accepts POST to create a vault and GET to list vaults. The item path /v1/vaults/{vault_id} accepts GET to read a vault and POST to edit it. Single-vault calls produce `*anthropic.BetaManagedAgentsVault`, while listing produces a `*pagination.PageCursor` of vaults. The Anthropic Go SDK maps them to the beta methods `New`, `List`, `Get` and `Update` on `client.Beta.Vaults`.

```go
client.Beta.Vaults.New(ctx context.Context, params anthropic.BetaVaultNewParams) (*anthropic.BetaManagedAgentsVault, error)
client.Beta.Vaults.List(ctx context.Context, params anthropic.BetaVaultListParams) (*pagination.PageCursor[anthropic.BetaManagedAgentsVault], error)
client.Beta.Vaults.Get(ctx context.Context, vaultID string, query anthropic.BetaVaultGetParams) (*anthropic.BetaManagedAgentsVault, error)
client.Beta.Vaults.Update(ctx context.Context, vaultID string, params anthropic.BetaVaultUpdateParams) (*anthropic.BetaManagedAgentsVault, error)
```